Aisha runs a pair of food trucks. Her reports usually show sales, overdue invoices and labor. If the labor line vanished one week, she would spend her evening wondering whether her payroll records were broken.

The report-builder skill in Anthropic's small-business plugin tells Claude never to omit a metric silently, because a missing row reads as a data problem the owner will go hunting for. Under its output template, the metric stays in place, marked "n/a" (not available) with the reason:

```
**Labor** — n/a (QuickBooks payroll accounts unavailable this run)
```

Every unavailable source is then repeated once at the bottom:

```
Not available this run: QuickBooks payroll accounts, Square (auth expired).
Everything else pulled clean.
```

From those lines Aisha can see which number is absent, why it is absent and that the rest of the data came through.